You tightened an agent's tool permissions, yet a session opened earlier still behaves the old way. That is expected in the Claude Managed Agents beta: each running session holds on to its original toolset configuration, and an agent update reaches only sessions created after it. The fix for the existing session is to update its own tools. Policies for future sessions come from the agent's `tools` configuration, which is first set at creation and can be edited by updating the agent.